**`run_tools_eagerly` (TypeScript: `runToolsEagerly`)**

`run_tools_eagerly` turns on early start in the tool runner, the helper in Anthropic's Python and TypeScript SDKs that runs the agentic loop. With it, a call to the beta browser or computer toolset can begin while Claude's response is still streaming, whereas the default waits for the response to end. Pass it to the runner together with `stream`:

```python
stream=True, run_tools_eagerly=True
```

TypeScript uses `stream: true` and `runToolsEagerly: true`. Setting `stream` means each pass through your loop over the runner yields a stream, not a message.